**Benefits of the proxy pattern**

The proxy pattern, in which a proxy outside a Claude Code or Agent SDK agent's security boundary injects credentials into outgoing requests, has four benefits:

1. The agent never sees the actual credentials.
2. The proxy can enforce an allowlist of permitted endpoints.
3. The proxy can log all requests for auditing.
4. Credentials are stored in one secure location rather than distributed to each agent.